# Two layers of protection for pixel coordinates in Claude vision

When Claude returns a bounding box or a point, the numbers are pixel positions in the image it processed. That image is smaller than the upload whenever the upload exceeds the model's image limits. Two techniques keep those numbers aligned with the file a developer holds.

**Layer one: resize before upload.** This is the most reliable approach, because the file sent is then the image Claude processes and no conversion is needed. Send the resized image without padding. Claude pads the bottom and right edges itself, and that padding leaves the coordinate origin where it was. The prompt should request pixel coordinates in explicit terms, for example: "Return the click point for the Submit button as `[x, y]` in pixel coordinates." The answer applies directly to the image that was sent. For normalized values, divide by the sent image's width and height. The original dimensions and the padded dimensions are both the wrong divisors.

**Layer two: refuse server-side resizing.** The first layer holds only while the pipeline keeps producing correct sizes. Images from a newly added origin, or a change to a model on another resolution tier, can bring server-side resizing back without any signal. An optional field on the image content block of a Messages request exposes the problem:

```json
{
  "type": "image",
  "source": { "type": "base64", "media_type": "image/png", "data": "..." },
  "transformations": { "oversized_image": "error" }
}
```

If an image marked this way would be resized, the request fails with a 400 `invalid_request_error`.

The second layer is opt-in. `oversized_image` has two values, `"error"` and `"downsize"`, and a block that omits the field behaves as `"downsize"`, so oversized images are shrunk automatically.